A developer builds an internal spending dashboard for a game studio that uses Claude to draft character dialogue. The chart groups cost by project, and a large slice is labeled with an empty value. She suspects lost data.

The empty value points to the default workspace. Workspaces organize API usage within a Claude Platform organization, and every organization has a default one with its own `wrkspc_` ID. The two reporting APIs treat it differently. Reports from the legacy Usage and Cost API show `null` for the default workspace's `workspace_id`. The Usage and Cost Analytics API reports that workspace's usage and cost under its `wrkspc_` ID.

If the dashboard stays on the legacy API, she can label the default workspace's `null` rows by name in her own code. If it reads from the Usage and Cost Analytics API, the default workspace can be grouped by ID like the others.